**Worked example: from a new client to a draft invoice with BillingMart**

A designer keeps her billing in BillingMart and has connected Claude to her workspace through BillingMart's MCP server, a service that gives Claude named tools to call. The connection lets her manage billing and business records by asking in natural language. The pairings of request and tool below are illustrative and follow the tool names in the plugin's listing.

1. She asks Claude to set up a new customer and record a contact person. The matching tool names are `create_client` and `add_client_contact`.
2. After the customer accepts an estimate, she asks for it to become an invoice, which corresponds to `convert_estimate_to_invoice`. For a job with no estimate, `create_draft_invoice` is the relevant name, and `create_deposit_invoice` fits a deposit.
3. An extra piece of work needs billing. The server lists `add_line_item` and `add_to_invoice`.
4. A subcontractor's bill arrives with a document, and `create_bill` and `attach_bill_document` are the tools named for that side.
5. Later she requests a statement for the customer (`client_statement`) and retires old records (`archive_client`, `archive_vendor`).

According to the listing, writes made through the server create drafts, so the invoice from step 2 is a draft. If she then asks Claude to send it to the customer or to take a payment, that action becomes a request for human approval in BillingMart, because it would send a communication or move money.